**The `artifacts` object in Claude Desktop's JSON configuration**

`artifacts` is the JSON object that held the four Beta artifact settings listed in Claude Desktop v7.37095.0 (2026-11-24). The JSON form serves non-MDM users or Bootstrap, meaning a local file or bootstrap remote configuration in place of plist or registry deployment.

```json
{
  "artifacts": {
    "enabled": "<boolean>",
    "designSystemPlugins": ["<string>"],
    "design": {
      "enabled": "<boolean>"
    },
    "slides": {
      "enabled": "<boolean>"
    }
  }
}
```

Here `enabled` corresponds to the MDM key `artifactsEnabled`, `designSystemPlugins` to `artifactsDesignSystemPlugins`, `design.enabled` to `artifactsDesignEnabled`, and `slides.enabled` to `artifactsSlidesEnabled`.